**Two identical model request spans in the observability platform**

Seeing what looks like the same `anthropic.model_request` span twice doesn't necessarily mean that the Claude API made two model requests. OpenTelemetry spans may be delivered again, for instance on a retry, and both copies stay if the platform keeps duplicates. Token totals then include that span's usage twice. To avoid this on such a platform, count one span for each distinct combination of trace ID and span ID.